**Decision guide: stop, retry or continue in an invoice-chase run**

The file gotchas.md belongs to invoice-chase, a skill in Anthropic's small-business plugin in the anthropics/knowledge-work-plugins GitHub repository. It records known failure modes for chasing overdue invoices through QuickBooks, PayPal, Stripe and Airwallex. For the connector problems below, it tells Claude whether the run should go on.

**Is the Airwallex connector the developer one? Stop.** The plugin declares airwallex, the production connector at `mcp.airwallex.com/mcp`. The other connector, airwallex-developer, provides a sandbox plus docs. When the owner has connected it by mistake, all figures are sandbox data, so Claude reports that and halts.

**Does the Airwallex legal name differ from the business name? Verify before concluding anything.** `get_account_details` can return a non-matching legal name while the account nickname does match. Claude checks the nickname or identifiers and does not end the run over the legal name alone.

**Did a 7-day PayPal query return 429? Retry.** A 429 is a rate limit error. The skill says PayPal's MCP connector rate-limits aggressively on wide date windows, most often when one call covers 14–30 days of transactions. For that reason the default query already uses `transaction_status: S` (settled only) and a 7-day window ending today. If that fails, Claude retries at once with a 3-day window, which reduces the response payload and usually succeeds.

**Did the 3-day retry also return 429? Continue with a warning.** Claude skips the PayPal cross-reference entirely for the run, scores from QuickBooks only, and labels each customer in the summary table "PayPal unavailable — verify manually". The owner has to know the cross-reference was skipped before approving any sends, so the warning is never silently removed.